**Q: How many examples does an eval really need? We're just starting, but eventually we'll be comparing very similar setups.**

The audit checklist in Anthropic's eval-audit-and-sweep skill, from the "Picking the Right Model" workshop, ties dataset size to the size of the effect being measured. Twenty to fifty realistic, fast-to-run examples are usually enough to start, because early on the differences you care about are large relative to noise. More tasks should be added as the product matures. For stable comparisons between closely matched systems, the checklist calls about 50+ cases per slice of interest a reasonable target, with confidence intervals reported alongside the point estimate. When the set is smaller, run multiple trials per example and report the spread.